**Should I call my Idira SWA fetch function once at startup and give the resulting string to the Anthropic Python client?**

Give the client the function itself, uncalled. The Anthropic Python SDK invokes this token provider each time it needs a new access token. It goes inside `WorkloadIdentityCredentials`, which you pass through the `credentials` argument. Below, `fetch_jwt_svid` is your function that returns a JWT-SVID string from the Idira Secure Workload Access Agent:

```python
import os
import anthropic
from anthropic import WorkloadIdentityCredentials

client = anthropic.Anthropic(
    credentials=WorkloadIdentityCredentials(
        identity_token_provider=fetch_jwt_svid,
        federation_rule_id=os.environ["ANTHROPIC_FEDERATION_RULE_ID"],
        organization_id=os.environ["ANTHROPIC_ORGANIZATION_ID"],
        service_account_id=os.environ["ANTHROPIC_SERVICE_ACCOUNT_ID"],
        workspace_id=os.environ.get("ANTHROPIC_WORKSPACE_ID"),
    ),
)
```

The remaining four arguments identify your Workload Identity Federation rule, organization, Anthropic service account, and workspace, read here from environment variables.